# Line by line: the cosign script for an MCP tunnel release

This script checks a Claude Enterprise MCP tunnel release before an install or upgrade. It needs cosign 3 or later, which is a Docker Compose deployment prerequisite alongside OpenSSL 3, Docker Compose 2.24 or later on a Linux host or VM, and a user with Docker and `sudo` access.

```bash
(
  set -- \
    --certificate-identity-regexp '^https://github\.com/anthropics/(mcp-gateway|tunnel)/\.github/workflows/publish\.yml@refs/heads/main$' \
    --certificate-oidc-issuer https://token.actions.githubusercontent.com
  for REF in \
    us-docker.pkg.dev/anthropic-public-registry/charts/tunnel@<chart-digest> \
    us-docker.pkg.dev/anthropic-public-registry/images/tunnel-gateway@<gateway-digest> \
    us-docker.pkg.dev/anthropic-public-registry/images/tunnel-client@<client-digest>
  do
    cosign verify "$@" "$REF" > /dev/null &&
      cosign verify-attestation --type slsaprovenance1 "$@" "$REF" > /dev/null &&
      echo "Verified $REF" || exit 1
  done
)
```

**`set --`** holds the two identity flags that both cosign commands reuse. Should the signing identity change, the MCP tunnel releases page lists the new `--certificate-identity-regexp` value.

**`for REF in`** lists what Anthropic's release workflow signs: the Helm chart, the proxy image `tunnel-gateway`, and `tunnel-client`. Replace each placeholder with a digest that starts with `sha256:`. Copy the digests and the chart version from the releases page, never from the registry, since older signed releases pass the same check.

**`cosign verify`** checks the signature, and **`cosign verify-attestation --type slsaprovenance1`** checks the provenance. This manual step is needed before every install or upgrade because Helm, Argo CD and Docker don't check the signatures.

**`echo "Verified $REF"`** prints only after both checks pass, and the first failure ends the loop. Three `Verified` lines mean you deploy by those digests, copying the release to a private registry if you use one. With fewer than three, you don't deploy.

If you built images for a forward proxy on another release, rebuild them on the one you verified.